OAuth without a browser redirect is available in the Zoom Apps SDK (`@zoom/appssdk`) under the name In-Client OAuth. The resulting `code` and `state` reach the app through an event, `onAuthorized`, and the method that starts the flow is `authorize()`, which is given `codeChallenge` and `state`:

```javascript
await zoomSdk.authorize({ codeChallenge: '...', state: '...' });
```

A different need, prompting a guest or an authenticated user to authorize, is met by a separate method called `promptAuthorize()`:

```javascript
await zoomSdk.promptAuthorize();
```